Claude in Chrome can be asked to update Salesforce opportunity records while it logs call activities, based on what the user learned in the calls. An example follow-up prompt is: "For Acme Corp, move the opportunity to "Demo Scheduled" and update the close date to end of Q1. Add Competitor X to the competitors field." The extension is available to all paid plan users and works through the Salesforce session already logged in within Chrome.